A bakery's custom-cake chat overwrites its history with whatever the "condense this" call returns. One day no summary arrives, and the customer's flavors and pickup date vanish.

On-demand compaction, a Claude API beta, is safe in a loop when the stop reason is examined first. Regular turns and the summarization call both go through `client.beta.messages.create` in Python, sharing the beta, the model and the system prompt:

```python
summary = client.beta.messages.create(
    model="claude-opus-5-6",  # same as regular turns
    max_tokens=16000,
    system=SYSTEM,  # same as regular turns
    betas=["compact-2026-09-04"],
    messages=history,
    compaction={"type": "summarize"},
)
if summary.stop_reason == "compaction":
    history = [{"role": "assistant", "content": summary.content}]
```

Only a stop reason of `"compaction"` leads the code to use the returned block, which then becomes the whole history. Any other outcome leaves `history` as it was, so the cake order survives, and the loop asks for a summary again once the next turn is done.